Months ago, a developer silenced 400 errors in a code-review bot on Claude Fable 5.2 by enabling a beta setting. The bot still trims old messages on every turn, and a teammate now asks whether the setting can simply stay forever.

The setting is `thinking.block_binding.prefix_mismatch_behavior` with the value `"drop_block"`, sent with the `thinking-binding-controls-2026-08-01` beta header. When a request fails the prefix check (something before a thinking block has changed), the Claude API discards the affected blocks and continues.

On Claude Fable 5.2 and Claude Mythos 5.2, this is meant as a temporary measure. The reason is that dropping thinking blocks can raise output tokens. The lasting repair is to remove the edit that fails the check, which for this bot means no longer trimming history and only adding to `messages`. `"drop_block"` covers the period while that work is done.